Claude Platform on AWS organizations and Claude Models on Google Cloud (Anthropic managed) organizations do not create Compliance Access Keys or Admin API keys. They read the Compliance API Activity Feed, or call the Safety Cases API, with their platform's credentials and base URL. One detail differs between them: on Claude Models on Google Cloud (Anthropic managed), the base URL is used without the workspace.